A programmatic `PreToolUse` hook in the Claude Agent SDK is a callback that checks a tool call before it runs. To block the call, it returns a `hookSpecificOutput` object whose `permissionDecision` is `"deny"`, and the text in `permissionDecisionReason` is given to Claude as the reason. Returning an empty dict (Python) or empty object (TypeScript) makes no decision, which leaves the call to the normal permission flow. This Python callback denies Bash commands containing `rm -rf`:

```python
async def audit_bash(input_data, tool_use_id, context):
    command = input_data.get("tool_input", {}).get("command", "")
    if "rm -rf" in command:
        return {
            "hookSpecificOutput": {
                "hookEventName": "PreToolUse",
                "permissionDecision": "deny",
                "permissionDecisionReason": "Destructive command blocked",
            }
        }
    return {}
```